Where a team wants to run its MCP tunnel for Claude Enterprise decides which setup it follows. To put the tunnel on a Kubernetes cluster, use Helm. For a Linux host, the matching choice is Docker Compose. Testing a tool call is part of the procedure either way, so neither route ends at deployment alone. Teams on Argo CD or `kubectl apply` (including Kustomize) follow the Helm instructions during an upgrade wherever their tool has none of its own.